Auditors and other stakeholders can be given a report of an organization's Claude security settings that separates automatically checked controls from those an Owner confirmed. That report is not a certification, and it does not guarantee compliance with any law or standard; Anthropic describes what it is drawn from as guidance based on its own recommendations. The report is a download of the security center page in Claude Enterprise, which was in beta as of November 5, 2026.